Where a workload runs decides how it should authenticate with Claude's `ant` command-line tool. A developer trying requests or running scripts on their own computer is the intended user of interactive sign-in, which is `ant auth login`. A build pipeline, a container or a server process is non-interactive, and the recommended choice there is Workload Identity Federation. Those are two of the credential sources that `ant` supports; API keys and named profiles are also on the list.